**Q: I'd like to quote Anthropic's discernment study in a training deck for colleagues who have barely used AI. How experienced were the people surveyed?**

Most were heavy, seasoned users. In the survey module of the September 2026 Anthropic Education Report "How people check Claude's work", which had 95 respondents for these items, 63 of 95 reported daily use. Of the same 95, 62 reported six or more months of experience with AI tools. The respondents were Claude Academy participants, and the report described their usage as well above the general population. It also noted that newer users' discernment challenges were underrepresented. For your deck, present the findings as a catalog of practices from experienced users, not as a benchmark for beginners.